Leilani self-hosts the tool side of a managed-agents session for a game studio's build agent. She wants to watch every tool call go by so that she can print it in a live console, and she would like to reuse the Go tools she already wrote for ordinary Claude conversations.

The Anthropic Go SDK has a session tool runner for this: `client.Beta.Sessions.Events.NewToolRunner(ctx, sessionID, anthropic.SessionToolRunnerOptions{...})`. It accepts the same `anthropic.BetaTool` shape, so her tools carry over. For each call that the session is waiting on, it runs the matching tool, posts the result and yields the dispatched call, which is what her console needs. After creating it she adds `defer runner.Close()`.

One job is outside its scope. The session tool runner sends no heartbeats for the work item. The worker made with `environments.NewEnvironmentWorker` does that, keeping the item alive until the session is done.